A Claude Code plugin author who wants to expose an external service as tools has four kinds of Model Context Protocol (MCP) server to pick from: a local process, a Server-Sent Events connection, a REST connection or a WebSocket connection. Their short names are stdio, SSE, HTTP and ws. This list of four comes from mcp-integration, one of the skills in the plugin-dev plugin published in anthropics/claude-plugins-official.